**Q: I've reviewed plenty of scanner output, and I'd say a finding pointing at the wrong line is worse than one the tool missed entirely. Does the Claude Security plugin see it that way?**

It does. The report spec for the Claude Security plugin for Claude Code requires every finding in `CLAUDE-SECURITY-RESULTS.md` to cite a real `file:line`. Its reasoning matches yours: a finding that points at the wrong line costs the reader more than a missed finding, because the reader loses trust in the rest of the report while chasing the bad reference. The location appears in each finding's **Where.** line. The spec's made-up SQL injection example shows the form:

> **Where.** `api/app.py:3` in `get_user` — CWE-89